Who holds the keys? Where does the data actually live? Can an operator get into a running system without the customer knowing? What happens if the software itself fails or is compromised? These are architecture questions for security leaders who are considering frontier AI, meant to take them past the level of policy. They come from Meir Amiel, Salesforce's President and Chief Trust and Infrastructure Officer, in his December 18, 2026 interview with Anthropic.